**`requireRole(allowedRoles)`**

`requireRole` is example Express middleware in the Zoom plugin's authorization-patterns reference, meant for a developer's own backend. It reads the role from `req.user?.role`, which the app's own auth system supplies. A missing or disallowed role gets an HTTP 403 JSON response; otherwise the middleware calls `next()`.

```javascript
function requireRole(allowedRoles) {
  return (req, res, next) => {
    const userRole = req.user?.role; // From your auth system
    
    if (!userRole || !allowedRoles.includes(userRole)) {
      return res.status(403).json({
        error: 'forbidden',
        message: 'Insufficient role permissions',
        required_roles: allowedRoles,
        your_role: userRole || 'none'
      });
    }
    
    next();
  };
}
```